A student named Wen is building a travel assistant for a class project. She has a function that fetches the weather and has written a list of its arguments, but she is unsure whether that list alone is enough to hand to Claude.

The argument list covers only one of three parts. A complete tool specification for Claude, which is the definition Claude reads to understand a function it can call, consists of these fields:

- `name` is the function name, for example "get_weather".
- `description` says what the tool does and when to use it.
- `input_schema` is the actual JSON schema that describes the arguments.

Wen's argument list belongs in `input_schema`, rewritten in JSON Schema format. She still needs to add `name` with her function's name, and a `description` explaining that the tool fetches weather and in which situations Claude should use it.